The requests from a trip planning app to `claude-opus-5-6` have never included a `thinking` parameter. When a Claude API 400 error says a thinking block "is bound to a different conversation," the developer hesitates, worried that adding the parameter would switch on a new mode in the middle of an itinerary.

That worry doesn't apply here. Models with preserved thinking, `claude-opus-5-6` among them, think adaptively by default. Adding `thinking` with `type` set to `"adaptive"` in order to carry `"drop_block"` changes nothing else:

```json
{
  "thinking": {
    "type": "adaptive",
    "block_binding": {
      "prefix_mismatch_behavior": "drop_block"
    }
  }
}
```

The `"drop_block"` value makes the API drop the thinking that a change to earlier content invalidated. It requires the beta header `anthropic-beta: thinking-binding-controls-2026-08-01` and must be sent on every later request in the conversation.